**`permissions.denyInsteadOfPrompting` and the question and plan tools**

`permissions.denyInsteadOfPrompting`, when `true`, does more than deny calls that would prompt. Claude Code also leaves out three tools: `AskUserQuestion`, `EnterPlanMode`, and `ExitPlanMode`. As a result, a session in plan mode can't leave it on its own. One exception applies: a teammate in an agent team keeps `EnterPlanMode` and `ExitPlanMode`. The setting requires Claude Code v2.1.319 or later.